# The top level of an MCPB manifest (schema v0.4)

MCPB is a way to package a local stdio MCP server together with its runtime, so that users can install it without Node or Python. A bundle is described by a JSON manifest. The `build-mcpb` skill, part of the `mcp-server-dev` plugin in the GitHub repository anthropics/claude-plugins-official, documents version 0.4 of the manifest format in its reference file `manifest-schema.md`, which is validated against `github.com/anthropics/mcpb/schemas/mcpb-manifest-v0.4.schema.json`.

The schema is closed. It sets `additionalProperties: false`, which means that any key it does not define is rejected. Including a `"$schema"` key with the value `https://raw.githubusercontent.com/anthropics/mcpb/main/schemas/mcpb-manifest-v0.4.schema.json` lets an editor validate the file.

Six fields are mandatory. `manifest_version` is the schema version and is set to `"0.4"`, while `version` is the semver version of the author's own package. `name` identifies the package, must be unique, and is written in lowercase with hyphens. `description` is the one-line summary that the marketplace shows. `author` has the shape `{name, email?, url?}`, and `server` holds the entry point and launch configuration.

The remaining fields are optional. For presentation there are `display_name`, which falls back to `name`, `long_description`, which is Markdown for the detail page, `icon` or `icons`, and `screenshots`. URLs go in `homepage`, `repository`, `documentation`, `support` and `privacy_policies`. `license` takes an SPDX identifier, `keywords` is an array of search strings, and `localization` holds i18n bundles. `user_config` defines install-time settings and `compatibility` states host, platform and runtime requirements.

`tools` and `prompts` are declarative lists that exist for marketplace display; nothing enforces them at runtime. When a server's tools or prompts are dynamic and cannot be listed statically, the manifest sets `tools_generated` or `prompts_generated` to `true`.